The roadmap-update skill in Anthropic's product-management plugin has advice for avoiding what it calls "roadmap whiplash". A roadmap should not be changed for every piece of new information, and there should be a threshold for change. The skill also recommends batching roadmap updates at natural cadences, monthly or quarterly, unless something is truly urgent.